An end user disconnects Slack from your product but keeps their other integrations. In Claude Managed Agents (beta), the user's vault holds a credential for each connected service, and only the Slack credential's secret payload should be purged. Archiving the whole vault would cascade to all of them, so target the individual credential, supplying the vault ID and then the credential ID:

```
POST /v1/vaults/{id}/credentials/{cred_id}/archive
```